**Closing a session with or without its history**

The choice for a finished Claude Managed Agents (beta) session turns on whether its history is still needed. To retain the history while refusing further events, archive the session. To discard the session record, its events and its sandbox for good, delete it. A running session accepts neither until it has stopped. Retiring the agent is no shortcut, because running sessions continue after their agent is archived.